Searching and analyzing firms, deals, funds and key players from inside an AI workflow is what PitchBook offers its clients through Claude. The company says that this work yields market benchmarking, actionable intelligence and trusted insights for confident decisions. PitchBook's own MCP server, where MCP stands for Model Context Protocol, powers the capability, which appears in the Claude marketplace as PitchBook Premium.